**Showing a countdown next to the Verification Portal link**

*I'd like our UI to display time remaining on an enrollment link. Should I hardcode 60 minutes, or dig the expiry out of the token in the URL?*

Neither. When you create the link with `POST /v1/user_profiles/{id}/action_urls` on the Claude API, the response states the cutoff:

```json
{
  "type": "user_profile_action_url",
  "url": "https://portal.anthropic.com/enroll?enrollment_token=...",
  "expires_at": "2026-03-15T11:00:00Z"
}
```

Count down to `expires_at`, the time at which the link stops working. It falls about an hour after creation, so a fixed 60 minutes is only an approximation. Hand `url` to the end customer unchanged. Its format can change, so don't parse it or assemble one yourself.